**Three shortcuts in a Claude cost migration, and what each one misses**

Teams moving a Claude API app from an older model and prompt to a current model often try to shorten the eval-driven cost search. These three shortcuts each hide something.

**Shortcut 1: change the model and keep the prompt.** The upgrade may not be where the gain is. One measured migration had two arms. With a heavily dated, extended prompt, the new model alone barely moved accuracy, while auditing that prompt recovered more than ten times the gap. With lightly planted cruft, the gap was about 2×, so the multiple scales with how dated the prompt is. Newer models also take legacy scaffolding more literally, which can scramble the model ranking and add cost. A single inexpensive `prompt-audit` pass before any kept measurement de-noises the comparisons that come after.

**Shortcut 2: choose the model first, then adjust effort.** Comparing models at default effort and tuning only the winner never tests a stronger model at lower effort. That pairing is frequently the cheapest configuration, because the stronger model tends to spend fewer tokens on the same task and can lead on score as well. How many fewer is not fixed. The pattern comes from list prices and ordinary-sized tasks and depends on the benchmark, so it needs confirming on the app's own eval.

**Shortcut 3: skip the planning and run everything.** Sweeping every model and effort pairing does reach the stronger-model, lower-effort cell, at the price of many expensive cells along the way.

A staircase walk answers the second and third shortcuts. It lays tiers and effort levels out as one surface and follows the edge of the region that meets a pre-registered quality floor.